A board-game publisher's rules-explainer bot is moving to Claude Opus 5.6. The company's existing Claude traffic has never been retained, and the developer assumes that the new model inherits the same treatment.

The assumption needs checking. Claude Opus 5.6 requires 30-day data retention unless the organization qualifies to use it with Zero Data Retention (ZDR). There are two routes to look at:

- An organization eligible for Enterprise Frontier Safeguards (EFS), the beta ZDR offering that writes encrypted Sealed Safety Data to the customer's own bucket, can use EFS for Claude Opus 5.6.
- An organization with a Legacy ZDR arrangement might not need EFS. It should check whether it can use Claude Opus 5.6 under Legacy ZDR.

Amazon Bedrock and Claude Models on Google Cloud (Google managed) differ: eligible customers there can qualify for ZDR on this model without a bucket.